An on-demand compaction call inherits its configuration from the conversation it summarizes. In this Claude API beta (`compact-2026-09-04`), the request runs on the conversation's model and under the conversation's `system`, `tools` and `thinking` settings. What it adds is the `compaction` field and a `max_tokens` large enough to hold a summary:

```json
"compaction": {"type": "summarize"},
"max_tokens": 16000
```

The value 16,000 shown here is the low end of the recommended range.